Suppose a command should write to the current directory, `src/` and `test/`, leave `.env` and `secrets/` unchanged, and have no read access to `~/.ssh`. Three filesystem lists express that: `allowWrite`, `denyWrite` and `denyRead`. With no domains in `allowedDomains`, the result is the recipe that Anthropic Sandbox Runtime (srt) offers for restricting a command to specific directories.

```json
{
  "network": {
    "allowedDomains": [],
    "deniedDomains": []
  },
  "filesystem": {
    "denyRead": ["~/.ssh"],
    "allowWrite": [".", "src/", "test/"],
    "denyWrite": [".env", "secrets/"]
  }
}
```